When Claude saves a workspace note from a public Slack channel, that note is read throughout the same workspace, including in private channels. The flow runs one way for private channels, whose writes go solely to their own store. Every channel also holds notes of its own, and no memory spans the whole organization. These rules describe Claude Tag memory, and they differ from the way Claude Tag bundles inherit from **Slack** down to workspaces and channels.